# Locks in Claude Code managed settings: a study of "managed only" keys

Claude Code reads settings from several levels, including user, project and managed, where managed means deployed by the organization. Some keys that only a managed source can set act as locks on a different, more widely settable key.

The network pair is the clearest case. Any level can set `sandbox.network.allowedDomains`. Adding `sandbox.network.allowManagedDomainsOnly` narrows the sandbox's network allowlist to managed allow entries, for example `allowedDomains` and `WebFetch(domain:...)` allow rules, and sandboxed commands are automatically blocked from other domains.

For files, `sandbox.filesystem.allowManagedReadPathsOnly` set to `true` means that only managed `filesystem.allowRead` paths are respected. The lock is one-sided, because `denyRead` still merges from every source.

For MCP servers, `allowManagedMcpServersOnly: true` leaves the managed `allowedMcpServers` as the only list respected. It is easy to confuse with `managedMcpServers` (Claude Code v2.1.259 or later), which is also managed-only but is no lock: it supplies remote MCP servers to all users alongside their own.

`strictPluginOnlyCustomization` locks by origin. It blocks skills, agents, hooks and MCP servers that come from user and project sources, all four when `true`, or the ones an array names.

```json
{
  "allowManagedMcpServersOnly": true,
  "strictPluginOnlyCustomization": true
}
```

The plugin marketplace keys, managed-only as well, mix restriction with guidance. `strictKnownMarketplaces` governs the marketplace sources that users can add and install from, and `blockedMarketplaces` lists blocked sources. `pluginSuggestionMarketplaces` sets whose plugins may be suggested in the terminal, while `pluginTrustMessage` appends custom text to the plugin trust warning.